Marcus manages a wet lab and noticed the name of his team's lab software in the connector table of Anthropic's Bio-Research plugin. He assumed it would be ready to use after installation, then saw an asterisk beside the name.

The asterisk is a warning. In the plugin's `CONNECTORS.md`, in the `anthropics/knowledge-work-plugins` GitHub repository, the Lab platform category lists Benchling, and the footnote reads "Placeholder — MCP URL not yet configured". An MCP server is the integration through which the plugin reaches a tool, and for Benchling the address of that server has not yet been filled in. Marcus should therefore not treat Benchling as a working, pre-configured connection.

Plugin files refer to the category as `~~lab platform`, which stands for whatever lab platform the user connects. No other options are listed for it.